A project-management assistant gets its tools from a partner's MCP server through the Claude API's MCP connector. The partner adds tools from time to time, sometimes while a user's conversation is open. The developer, about to move from Claude Fable 5.1 to Claude Fable 5.2, wonders whether this matters.

It does for preserved thinking, in which replayed `thinking` blocks are checked against the conversation that preceded them. With the MCP connector, a tool list that changes between requests is an edit for Claude Fable 5.2 thinking blocks. The same change is not an edit for Claude Fable 5.1 or Claude Opus 5.5 blocks, so an integration that showed no such break on those models may show one after the move.

On any model with preserved thinking, test the integration, or pin the MCP server's tool list where pinning is supported.